**Our Claude Code deployment connects through a cloud provider. Are `modelOverrides` and gateway routing my only ways to stop model capability guesses from shifting between versions?**

No, a cloud provider connection gives you a third route: declare a pinned model's capabilities. The underlying problem is that Claude Code applies default assumptions about adaptive reasoning, the effort parameter, and the context window to any model ID the installed version doesn't recognize, and an upgrade can change that treatment without an error. The general fixes are routing Anthropic model IDs at the LLM gateway or adding a `modelOverrides` entry that maps the Anthropic model ID to your alias. On a cloud provider connection, you can declare the pinned model's capabilities instead of doing either, which keeps those assumptions constant across Claude Code upgrades.